**Decision guide: does Session Report answer your Claude Code usage question?**

Three checks help a Claude Code user decide whether the Session Report plugin, found in the plugin marketplace on claude.com, fits the question they have.

**Check 1: Is the question about one of the topics the report covers?**
The plugin's listing names five. A developer who asks which prompts cost the most is asking about the most expensive prompts, which the report includes. Someone who asks how many tokens (the units used to count model input and output) their sessions consumed is also covered. Questions about cache efficiency, subagents or skills fall within the report's stated scope too.

**Check 2: Are the session records where the plugin looks?**
Session Report builds its report from local transcripts, which are the records of Claude Code sessions, kept in this directory:

```
~/.claude/projects
```

The sessions a user wants to study should therefore have their transcripts in that local folder, since that is the data the report is drawn from.

**Check 3: Is an HTML report the form you want?**
What the plugin generates is an explorable HTML report of Claude Code session usage. It suits a reader who wants to browse through usage in that format.

When all three answers are yes, Session Report matches the need: the question concerns tokens, cache efficiency, subagents, skills or the priciest prompts, the transcripts sit in `~/.claude/projects`, and an explorable HTML report is the desired result.